**Writing a lint rule to run before we flip our model string to `claude-sonnet-5`. Which request fields should it flag?**

Flag two things, because both became causes of a 400 error when Claude Sonnet 5 launched on June 30, 2026. The first is manual extended thinking, the form where the request turns thinking on and names its own token budget:

```
thinking: {type: "enabled", budget_tokens: N}
```

Claude Sonnet 5 removed that form, so a request carrying it was rejected. The second is sampling parameters: setting `temperature`, `top_p` or `top_k` to a non-default value also returned a 400 on Claude Sonnet 5. Have the rule check all three parameters, since any one of them at a non-default value was enough to fail the request.